"Would you put your name on the final output?" and "Do you need to be transparent with anyone about how it was produced?" are questions that teachers answer about work made with AI's help. They close the list of note-taking prompts for a real task in Claude Academy's AI Fluency for K-12 Educators course, within the exercise named "End-to-end 4D workflow" after Delegation, Description, Discernment, and Diligence.